`first_stream_post_ms`, `first_stream_post_ack_ms` and `first_stream_post_wall_ms` are optional fields on `SDKResultMessage` in the TypeScript Agent SDK that time the upload of a turn's first stream event. They require Agent SDK v0.3.260 or later. Claude Code records them only in sessions that it streams to claude.ai, such as cloud sessions, and the results that `query()` yields don't carry them.

```typescript
first_stream_post_ms?: number;
first_stream_post_ack_ms?: number;
first_stream_post_wall_ms?: number;
```